**Choosing `roles[]` values for List Invites: Console and API organizations versus Claude Enterprise**

The Claude API's List Invites endpoint (`GET /v1/organizations/invites`) has three optional filters, `email`, `roles[]` and `statuses[]`, alongside the optional pagination parameters `after_id`, `before_id` and `limit`. Use `roles[]` when the question is about the role on an invite. It keeps invites whose `role` equals one of the values supplied.

The first decision is which kind of organization you are querying, because the accepted values depend on the organization type.

| Value | Console and API organizations | Claude Enterprise organizations |
|---|---|---|
| `user` | accepted | accepted |
| `developer` | accepted | not listed |
| `billing` | accepted | not listed |
| `admin` | accepted | not listed |
| `claude_code_user` | accepted | not listed |
| `owner` | not listed | accepted |
| `primary_owner` | not listed | accepted |
| `membership_admin` | not listed | accepted |
| `managed` | not listed | accepted |

Each type accepts five values, and `user` is the only one they share. A filter written with `admin` or `developer` fits a Console or API organization, while one written with `owner` or `membership_admin` fits Claude Enterprise.

The second decision is how many roles you need. For one role, pass `roles[]` once. For several, repeat the parameter. The values are OR'ed together, so an invite matches if its role equals any of them. This request, for a Console or API organization, returns invites whose role is `developer` or `claude_code_user`:

```bash
curl -G https://api.anthropic.com/v1/organizations/invites \
    --data-urlencode 'roles[]=developer' \
    --data-urlencode 'roles[]=claude_code_user' \
    -H 'anthropic-version: 2026-10-21' \
    -H "Authorization: Bearer $ANTHROPIC_API_KEY"
```